**Coming from vector databases here. Is a Claude Managed Agents memory an embedding record with a token limit?**

The Claude Managed Agents API defines it more simply: a memory is one text document kept inside a memory store, and its limit is a size, at most 100KB per memory. The store is the persistent, workspace-scoped container, and each memory is a separate document within it. Text larger than 100KB has to be spread over several memories.

You reach the documents through the store's collection path:

```http
GET /v1/memory_stores/{memory_store_id}/memories
anthropic-beta: agent-memory-2026-07-22
```

A `POST` to that path creates a memory. These endpoints are in beta and use `agent-memory-2026-07-22` instead of `managed-agents-2026-04-01`; a memory store request that carries both headers returns a 400.